To give every Managed Agents session its own short-lived Docker container on a machine you control, the Docker demos in claude-quickstarts treat the self-hosted environment as a queue of work. Something on the host has to claim sessions from that queue and launch a container for each one. The launching is done by a script named `on-work.sh`, and the claiming is done, with the environment key as its credential, by the `ant` CLI command `ant beta:worker poll --on-work on-work.sh`.